**Q: I'm writing an import script. What's the layout of the CSV from Claude Academy's Org reports?**

Each row is one learner in one course, so someone with three courses has three rows. The columns are:

```
claude_account_id
learner_email
course_slug
course_title
state
enrolled_at
completed_at
badge_issued_at
```

The `state` column holds one of five values: Enrolled, In progress, Completed, Badge earned, or Withdrawn. All times are given in UTC. Watch out for `learner_email`, because it is blank on some rows. Those learners can still be identified by `claude_account_id`, which makes it the safer column for matching people in your script.